A site reliability engineer, Dmitri, is writing a parser for the reply that Anthropic sends after he registers his company's token issuer. The two nested objects are the part he has not mapped yet.

The reply comes from Create Federation Issuer in the Claude API (`POST /v1/organizations/federation_issuers`), called with an `org:admin` OAuth access token rather than an Admin API key. Its example response includes:

```json
{
  "jwks": {
    "type": "discovery",
    "ca_cert_pem": "ca_cert_pem",
    "discovery_base": "discovery_base"
  },
  "poll_status": {
    "consecutive_failures": 0,
    "last_fetched_at": "2019-12-27T18:11:19.117Z",
    "next_poll_at": "2019-12-27T18:11:19.117Z"
  }
}
```

`jwks` says how signing keys are obtained, and this shape belongs to discovery mode. `poll_status` reports Anthropic's key polling: failures since the last success, the last successful fetch, and the next scheduled fetch, which is null if paused. The whole object is typically null for inline-key issuers, before polling starts, or when status is temporarily unavailable.